A Claude Enterprise organization may want someone to hold full admin permissions while a role still decides the models, connectors, and features available to that person. Anthropic announced a beta setting for this combination on October 20, 2026. It attaches an Owner's admin permissions to a custom role and leaves the role's control over model, connector, and feature use in place. The setting is called Owner access.